**Making a plan last through a long cross-package session**

An approach agreed only in conversation can disappear during a lengthy Claude Code session that spans packages. As the work goes on, the session's context gets compacted, and earlier messages are not guaranteed to come through. What does come through is a plan stored in a file, since Claude Code puts that file back into context every time compaction happens. To get such a file, plan the change in plan mode before editing, and Claude writes the plan there.